**Stops in `run_task()`**

`run_task()`, the Python loop in the Claude Cookbook's Claude API latency guide, bounds the worst case three ways: a turn cap on model calls, a deadline computed from `TIME_LIMIT`, and `max_tokens`. The notebook helper `timed_stream` receives the deadline, and passing it raises `TimeoutError`. A timeout, or a `stop_reason` of `"max_tokens"` or `"refusal"`, ends the task and counts as wrong. One call before the cap, a last-call message is appended to the tool results.

```python
deadline = time.perf_counter() + TIME_LIMIT
while len(calls) < desk_agent.TURN_CAP:
    ...
    if len(calls) == desk_agent.TURN_CAP - 1:
        results = [f"{r}\n\n{desk_agent.TURN_CAP_MESSAGE}" for r in results]
```